**Structured outputs, strict tool use and typed helpers**

Structured outputs is the Claude Platform feature that makes Claude's response follow a JSON schema supplied by the developer. Strict tool use, a Messages API feature, applies to a different piece of output: it makes the inputs Claude writes for a tool follow that tool's JSON Schema. Typed structured output helpers are SDK helpers for the Messages API that do two jobs. They build the JSON schema from a type defined in the developer's code, and they parse Claude's response into that type.